`find_one_by` is a nested attribute of the `anthropic_organization_user` data source in the Anthropic Terraform provider, which is in public beta. Its nested schema has two fields, and both are optional. `email` is a String that filters by user email. `roles` is a List of String that filters by the User's organization role.

```hcl
data "anthropic_organization_user" "example" {
  find_one_by = {
    email = "user@example.com"
  }
}
```